**Which Claude connectors make sense for HR?**

A connector gives Claude access to a tool your team already uses, with the same permissions you have there. Four suit HR work, and the right ones depend on where your material lives:

- **Google Drive**, if your handbook, its addenda, and your onboarding template are kept in Drive.
- **Microsoft 365**, for the same material when your policy library is in SharePoint or OneDrive.
- **Gusto**, for headcount and people data used in reports.
- **BambooHR**, for employee records, time off, and reports.

For policy and template work, start with Google Drive or Microsoft 365. You can also browse the full set of HR connectors for other tools.